If a background test run for the package `api` raises `RuntimeError("The test run was stopped.")`, the text prepared for Claude reads "api: RuntimeError: The test run was stopped." That format, package name followed by error type and error message, is how the Python program in Anthropic's async tool loop tutorial describes an exception from background work. The text goes into a final Messages API `tool_result` under the call's original `tool_use_id`, flagged with `"status": "failed"`.